**Keeping the record in an eval hill-climbing loop**

Hill-climbing a Claude-powered app means running a fixed eval, changing something in the codebase, running again, and repeating. The `/claude-api hillclimb` workflow gives each round its own directory, `vN/`, which holds the per-case `results.jsonl`, the aggregate `summary.json`, the transcripts under `traces/`, and the change files. Once a round has run, a record-and-report phase follows, and its rules concern what counts as an official result.

First comes the loop's state file, `_state.json`. Its round number advances every round. Its `best` field moves only when the new round's test score is higher than the current best. A gain on the train cases, which are the ones read during analysis, does not qualify.

Second is where numbers live. Anything that will be reported has to be stored inside the `vN/` layout. That includes held-out cases that someone wrote privately, along with their raw results. A figure that exists only in a run log is not recorded.

Third is durability. A CI runner or a remote session is ephemeral and takes its disk with it when it ends. On such a machine, each round's `vN/` directory is also copied to storage that outlives the session.

Fourth is timing. A round's score is held back until all of its cases have landed, since a partial read can point up and then point down once the batch completes, or the reverse. When a mid-run figure cannot be avoided, it carries an `N/total` label so that readers see how many cases it covers.